The quality checks in Step 4 of Anthropic's clinical-trial-protocol skill (anthropics/life-sciences repository) set completeness requirements for Sections 8-11 of the generated protocol. Section 8 must contain all 9 AE/SAE (adverse event/serious adverse event) subsections, numbered 8.3.1-8.3.9. Section 9 must contain all 10 statistical subsections, numbered 9.4.1-9.4.10. Section 10 must include all operational subsections, and Section 11 must include 30-60 references organized by category.